**Q: After years of working with other LLM APIs, my habit is to throw away any reasoning output and resend only the answers. Does that habit carry over to Claude's thinking blocks?**

Only partly. A thinking block is the part of a Claude API response that carries a summary of the reasoning Claude did before answering, and the rule for keeping it depends on the turn. While Claude is in a tool loop, calling tools and receiving their results, you must store the thinking blocks and send them back. Outside a tool loop, sending them back is recommended rather than required. The recommendation has a practical basis: the Claude models that keep earlier thinking blocks make use of that reasoning on later turns.